A team building a home-inspection report generator collects long written notes and many photographs for each property. Their workaround is to have a person caption every photo, then feed the notes to the model in small slices and stitch the answers together.

Claude Opus 4.8 accepts both text and images as input, so the photographs can be sent directly alongside the notes. Its context window is 1M tokens, roughly 555k words of text, which gives the team room to stop slicing the notes so finely.

Two limits shape the output. Claude Opus 4.8 produces text only, so the report comes back as writing, without generated pictures. A single response on the synchronous Messages API can reach 128K tokens at most. The 1M figure is the context window and the 128K figure is the output cap, so the team should size each report against 128K.